**Q: Suppose my tool function fails partway through. Is there a proper way to let Claude know it went wrong, so it doesn't treat the output as a normal answer?**

Yes. The tool result block in the Claude API, which reports what happened when you executed a tool, has an `is_error` property for this. Set it to True if an error occurred while running the tool. A successful run uses False, as in this Python example for a time lookup:

```python
{
    "type": "tool_result",
    "tool_use_id": tool_use.id,
    "content": "15:04:22",
    "is_error": False
}
```

For a failed run, change that last value to `True`. In both cases the block goes inside a user message, and its `tool_use_id` must match the `id` of the tool use block that Claude sent.